**Q: New org owner here. Is there a place during Claude for Government setup where I can see which seat tiers my organization has?**

Yes, the **Seat tiers** step of the Claude for Government organization setup wizard lists every seat tier available to your organization. It is the second step, coming after **Welcome** and before **Seats & credits**. To reach it while setup is unfinished, click **Resume setup** in the banner shown in the organization admin portal. Seeing a tier listed is separate from allocating seats, which happens outside the wizard. The Seat tiers documentation has more on creating and editing tiers.